**The Default model option under managed settings in Claude Code**

Claude Code's Default model option resolves to a particular model and can step down to other models. An organization's managed settings, the policy its administrators deploy, can block models. If that policy blocks the model Default resolves to and also every model it could step down to, a session that would start on Default does not run. Claude Code exits at startup instead of using a blocked model. The wording of the exit message depends on which setting did the blocking, `deniedModels` or `availableModels`.